**Q: If pregnancy affects who can enroll, does the template in the clinical-trial-protocol skill ask for anything extra?**

It does. The NIH/FDA protocol template in the clinical-trial-protocol skill, part of Anthropic's anthropics/healthcare repository, treats pregnancy as one form of reproductive status, alongside lactation and reproductive potential. When reproductive status is an eligibility criterion, the template says the protocol should provide specific contraception requirements, and it gives licensed hormonal or barrier methods as examples. The instruction is conditional: it applies when reproductive status is used to decide eligibility. It appears among the guidelines for developing the criteria listed in Sections 5.1 Inclusion Criteria and 5.2 Exclusion Criteria.